`betas` is an optional list of strings on the `anthropic_beta_environment` resource in the Anthropic Terraform provider. Its values are sent in the `anthropic-beta` header, in addition to `managed-agents-2026-04-01`, which is always sent, and the provider's own `betas`. Changing only this list updates the resource in place. If the API stops accepting one of the values, correct the list and run:

```shell
terraform apply -refresh=false
```